**I'm a Python dev filling in on a Go project. What does a properly error-checked, short-lived file upload to Claude look like from start to finish?**

Open the file, check the error, defer the close, upload with an expiry, check again, then read the result. With Claude API Go SDK 1.65.0 or later and no beta header:

```go
report, err := os.Open("report.pdf")
if err != nil {
    log.Fatal(err)
}
defer report.Close()

temporary, err := client.Files.Upload(ctx, anthropic.FileUploadParams{
    File:             anthropic.File(report, "report.pdf", "application/pdf"),
    ExpiresInSeconds: anthropic.Int(86400),
})
if err != nil {
    log.Fatal(err)
}
fmt.Println(temporary.ID, temporary.ExpiresAt)
```

`temporary.ID` is the Files API `file_id` for later messages, and `temporary.ExpiresAt` is the expiry time, 86400 seconds after upload. That expiry can't be changed, messages referencing the expired file fail, and deletion isn't guaranteed.